**The Steadybit connector for Claude: an overview**

Steadybit is a reliability and chaos engineering platform, and its connector appears in the Claude marketplace. The listing states the purpose in one line: "Find reliability risks in your systems: design, run, and analyze chaos experiments." A chaos experiment, in this setting, is a test whose run injects a fault into a system so that the outcome can be studied afterward.

The connector works against the user's own Steadybit tenant. Inside that tenant, Claude has three kinds of work available: it can explore what the user runs, it can design chaos experiments and execute them against those systems, and it can interpret what came out of them.

Exploration is the discovery part of that work. Through the connector, Claude can browse the tenant's environments, teams and services. It can search for targets with Steadybit's query language, where a target may be a host, a container, a Kubernetes workload or a cloud resource, and it can inspect a target's attributes. It can also see which chaos actions the user's teams are allowed to use.

All of this is bounded by who is asking. The connector acts as the user, so everything Claude sees is scoped to that person's own permissions. The boundary has three parts: the teams the user belongs to, the environments of those teams, and the actions those teams may run. The view Claude gets while browsing is therefore the user's view of the tenant, not a wider one.